**Practice problem: which installs count in an MCP tunnel CA check?**

*Setup.* An organization runs one MCP tunnel in Claude Enterprise. It has two Helm installs in the same Kubernetes cluster, and one of them is stopped. It also has a Docker Compose install on a Linux host, plus a second host that was added to it later. The tunnel's page lists one more certificate authority (CA) than the operator expected. No Compliance API alert has fired this month.

*Is a check needed when alerts are quiet?* Yes. Alerts on `tunnel_certificate_added`, `tunnel_certificate_revoked`, `tunnel_token_minted`, `tunnel_token_revoked` and `tunnel_archived` are useful, but they shouldn't be the only control. The CAs get checked after setup and on a schedule.

*Which installs supply a fingerprint?* Every one does. The stopped Helm install counts, and sharing a cluster doesn't let one install stand in for the other. Each Helm install is addressed by its own name and cluster context, and a Docker Compose install by its own deployment directory.

*What should the added host show?* It uses the CA of its first host.

*Where does the list go?* The operator compares the fingerprints with **Certificates** on the tunnel's page.

*What about the extra CA?* If nobody can account for it, the operator and an Owner follow the "Revoke an unused certificate" procedure. That procedure begins by ruling out an old CA that an install still serves. Should the CA remain unexplained, the response to a compromised MCP tunnel is also required, whether or not the Owner has already revoked it.